**An empty body versus an empty list for Claude Tag plugins**

These two request bodies look alike and have opposite results:

```json
{}
```

```json
{"plugin_ids": []}
```

The first leaves a Bundle's plugins untouched, and the second wipes them, as `null` would. Go clients clear with `[]string{}`, Java with `List.of()`, and the CLI with `--plugin-id '[]'`. A list of IDs is a replacement in which duplicates are ignored and omitted plugins are dropped, sometimes with no way to re-add them. The request is Update Bundle Plugins in the Claude Tag API, a beta open only to Claude Enterprise organizations.